`.or_unset()` and `.or_null()` adapt a Rust `Option` for the setter of a nullable field in the beta Anthropic Rust SDK for the Claude API. They differ in how they treat `None`. After `.or_unset()`, a `None` leaves the field out of the request. After `.or_null()`, a `None` is sent as `null`, and that often clears a stored value. Both methods require this import:

```rust
use anthropic::OptionExt;
```